The first upload of a crossword publisher's clue-style instructions contained the wrong files. The developer tries to remove that single bad revision so he can begin again, and the Claude API answers with a 400 error.

His request goes to the current Skills API, sent without the `skills-2025-10-02` header, where a Skill's only version cannot be deleted. The beta permitted it and left behind a Skill holding no versions. Two routes work now. He can delete the entire Skill, which removes its versions too, or he can upload a replacement first and delete the bad version afterward:

```python
from anthropic.lib import files_from_dir

client = anthropic.Anthropic()

new_version = client.skills.versions.create(
    skill_id="skill_01AbCdEfGhIjKlMnOpQrStUv",
    files=files_from_dir("clue_style_skill"),
)
```

The replacement in this Python example is a full snapshot, so it needs every file, and the `name` in its `SKILL.md` has to match the Skill's existing name.